A gym chain has a PHP member portal, a C# front-desk kiosk app and some shell scripts that use the `ant` CLI, all calling Claude. Its developer wants every piece on the same API version and needs to know which package versions line up, since the numbers look unrelated.

API version `2026-10-21` was released on October 21, 2026, along with client releases that send it by default:

| Client | Version |
|---|---|
| PHP SDK | 1.0.0 |
| TypeScript SDK | 1.0.0 |
| Python SDK | 2.0.0 |
| Go SDK | 2.0.0 |
| Ruby SDK | 2.0.0 |
| `ant` CLI | 2.0.0 |
| Java SDK | 3.0.0 |
| C# SDK | 13.0.0 |

For the gym chain, the matching set is PHP SDK 1.0.0, C# SDK 13.0.0 and `ant` CLI 2.0.0. These releases also had breaking changes that don't depend on the API version, so the upgrade calls for testing.